A principal investigator now has a striking combined view of two datasets from Claude, and his group meeting is tomorrow. He needs to propose what the lab should do next.

AI Fluency for Scientists, the beta course on Claude Academy, suggests a follow-up in the same chat, since a new view of existing data is most useful when it points to the next piece of research:

```
What data should I go and collect that would build on what this analysis suggests? Give me three options. For each one, say what question it would answer and what result would surprise you.
```

He gets three candidate directions, each tied to a question and to an outcome that would be surprising, which he can weigh with his team.